Before production requests move to a workspace with Enterprise Frontier Safeguards (EFS) on Claude Models on Google Cloud (Anthropic managed), you need evidence that its storage choices are in effect. You gather it by issuing test requests, watching your bucket for arriving objects, and reading the **Cases, transcripts** value shown for the workspace. By this point, the cloud resources are already added (part one) and EFS, which is in beta, is already on for the workspace (part two). This remaining work is the third and last part of setup, called "Check your setup".